**Design note: storing artifact analytics for a team dashboard**

A nightly job loads data from the Claude API's Get Artifact Activity endpoint (`GET /v1/organizations/analytics/artifacts`) into a reporting table. Five decisions follow from how the endpoint behaves.

**Reload recent days.** Data typically becomes available after a one-day lag, which varies by query, and it may shift by a few percent in the days that follow. The job overwrites recent dates rather than writing each one once. When a date is too recent, it reads the latest available day from the error.

**Key groups by id.** `rbac_group_id` identifies an RBAC group and is the stable key. `rbac_group_name` comes with it when name resolution is available, and is null for a deleted group or an unresolved name, so that column is nullable.

**Make dimension columns optional.** A row includes `product`, `user_id` or `rbac_group_id` only if the request grouped by that dimension through `group_by[]`.

**Label team views accurately.** A team page uses the `rbac_group_id` filter, which takes the tagged `rbac_group_...` id (the spelling the spend-limits API also uses) or a bare UUID. It matches users who held the group at any point in the UTC day, so someone who left at noon still counts for that day.

**Validate counts and product names.** `published_artifacts_created_count` can never be larger than `artifacts_created_count`, which gives a cheap load check. For Claude Code and Cowork, published means open to anyone with the link. A product lookup table shared with other analytics endpoints holds all five canonical Cost & Usage names: `chat`, `claude_code`, `cowork`, `office_agent` and `chat_cowork_unified`. `/plugins` yields only `cowork`, `claude_code` and `chat_cowork_unified`, and `/apps/chat/projects` rejects `product` as a filter or grouping.